The usage fields in a Claude API response settle whether prompt caching is working; code review does not. Three fields matter once an agent loop has warmed up. `cache_read_input_tokens` should dominate regular `input_tokens`, and `cache_creation_input_tokens` should come to roughly one turn of content. A creation figure near the size of the whole conversation means the history is being written to the cache again. A passing result holds only for the current prompt-assembly code, so the fields get read again after every change to how the prompt is built.